**Fargate and Cloud Run caps on Claude apps gateway draining**

Amazon ECS on Fargate and Cloud Run each cap how long a stopping Claude apps gateway replica can drain, that is, let in-flight requests and streams finish after `SIGTERM`. On Fargate, `stopTimeout` allows at most 120 seconds. Cloud Run stops an instance 10 seconds after `SIGTERM`, so open streams get at most 10 seconds there, whatever drain window is configured on the gateway.